A team that wants an endpoint to test each numeric and regulatory claim in a draft against the live web doesn't need to build a search crawler on Claude Platform. Declaring the web search server tool in the `tools` array is enough, because Anthropic runs the searches and returns results with citations in the same response. The output still needs review. Finding support for a statement online isn't proof that the statement is correct, so always double-check what Claude reports.